**My agent writes notes into a Managed Agents memory store, and I'd like a Slack ping each time one is added or edited. Which webhook do I tick in the Console?**

No webhook covers that. On Claude Platform, Managed Agents webhooks (HTTPS POSTs that Anthropic sends when a resource changes state) report on a memory store only as a whole, through `memory_store.created`, `memory_store.archived` and `memory_store.deleted`. A `memory_store.updated` type was left out on purpose, and neither individual memories nor memory versions emit any webhook event. Even deleting a store, which cascades to its memories and versions, produces only the single `memory_store.deleted` event. To drive your Slack ping, run a job that polls the memory-versions endpoints and posts when it finds a version it hasn't seen before.